**Q: Am I right that siege checks the final proof.md for pointers to its own working files? I'd hate to hand someone a proof citing notes they can't open.**

That is correct. After the finalize judge writes DIR/proof.md in the run directory, the math-proof siege skill runs a stand-alone check: a grep for references to run files such as query names, `.answer.md` files, summary.md, ledger.md, notes.md or index.md. The reason is that a referee reads proof.md alone and cannot open them. No output means the file is clean. On any match, the finalize judge is launched once more and told to write every argument out in full inside proof.md. The session notes "standalone-check: resent" in state.md and accepts that result without repeating the check.